**No session cookie does not mean no identity check**

Lacking a web presence does not exempt a Model Context Protocol (MCP) server from anti-phishing verification. If it cannot identify the user by a session cookie, it needs some other mechanism to confirm a match between the person who opens the link and the person the link was generated for. MCP 2026-07-28 sets this expectation for servers not reachable via the web when they use URL mode elicitation, the mode that sends users to external URLs for sensitive interactions.